Some Claude API integrations fit neither keyless path off a legacy workspace key. They have no identity provider, which rules out Workload Identity Federation, and they run somewhere other than your own computer, so CLI sign-in is not the recommendation. An unattended job on a server without an identity provider is one example. Such code still uses a Developer API key, and on Claude Platform the new key should be a personal key or a service account key. For the unattended job, a service account key fits because it survives one person leaving.